**Q: I'm generating samples myself for a Zoom Video SDK virtual microphone and the volume is way off. What range should the values be in?**

The Zoom plugin's "Send Raw Audio" example for Windows (anthropics/knowledge-work-plugins) attributes audio that is too loud or too quiet to PCM amplitude being out of range. Amplitude here means the size of the 16-bit signed sample values you send. The fix is to normalize them to the ±32767 range.

As a reference point, an amplitude of 16000 corresponds to 50% volume:

```cpp
const double amplitude = 16000;  // 50% volume
```

The example's tone generator uses that same value, multiplying it by a sine function to produce each sample of its 440 Hz test tone.